A new identity engineer at a university inherits a spreadsheet of job-based access levels that nobody has updated in months. He wants to rebuild it from live data: which access levels exist, and what each one allows.

In Anthropic's Compliance API these are compliance roles, and they live under an organization:

```
GET /v1/compliance/organizations/{org_uuid}/roles
GET /v1/compliance/organizations/{org_uuid}/roles/{role_id}
GET /v1/compliance/organizations/{org_uuid}/roles/{role_id}/permissions
```

The first call lists the compliance roles, the second gets one role by its `{role_id}`, and the third lists that role's permissions. All three paths include `{org_uuid}`, so he supplies the organization every time. To refill his spreadsheet, he lists the roles for the organization and then requests the `/permissions` path once per role, giving him a row of permissions for each.